Rafael is a build engineer at a game studio that keeps its code in Perforce. His programmers have heard that teams on git run several AI coding sessions side by side, each in a separate working area, and they assume the studio is shut out of that workflow.

Claude Code covers non-git version control systems through hooks, which are tied to lifecycle events in Claude Code. Users of Mercurial, Perforce or SVN define two hooks in their `settings.json`:

- `WorktreeCreate`
- `WorktreeRemove`

With both defined, they get the same isolation that git users get from Claude Code's native worktree support, where each session works in its own worktree, meaning an isolated working directory. Rafael's job is to add those two hooks for the studio's Perforce setup so that his programmers can run parallel sessions without moving to git.